The effort parameter steers how much a Claude model thinks under adaptive thinking, and its Claude API default depends on the model. Claude Fable 5.2 and Claude Mythos 5.2 default to `high`. Claude Opus 5.6, Claude Sonnet 5.6 and Claude Haiku 5.5 default to `medium`. All five use adaptive thinking, in which the model decides how much to think. It is always on for Fable 5.2, Mythos 5.2, Opus 5.6 and Sonnet 5.6, whereas Haiku 5.5 is listed as adaptive without the "always on" qualifier.